Nuisance callers are tying up the front desks at a group of veterinary clinics, and the managed service technician who supports them wants to shut out repeat offenders through code. Each clinic is a Zoom sub account, so he looks at the classic OAuth scope `phone:master`, "View and manage all sub accounts' Zoom Phone information".

In Anthropic's knowledge-work-plugins repository, the Zoom plugin's classic scopes reference shows inbound call blocking under this scope. An account's inbound block rules can be added, updated, listed and deleted, through entries such as Add an account's inbound block rule. For a single desk there is Add an extension's inbound block rule, and for a number nobody should hear from there is Mark a phone number as blocked for all extensions. Update a blocked list is also included, and List an account's inbound blocked statistics lets him review blocking figures afterward.